# Getting CLAUDE.md instructions into a Python Agent SDK run

CLAUDE.md holds project instructions, and an application built on the Python Agent SDK (`claude-agent-sdk`) may want them loaded for its agent. When the application writes out its own list of settings to read from disk, that list needs the string `"project"`. The list is the `setting_sources` option on `ClaudeAgentOptions`:

```python
from claude_agent_sdk import ClaudeAgentOptions

options = ClaudeAgentOptions(
    setting_sources=["user", "project"]  # "project" loads CLAUDE.md
)
```